Decision Tree Navigation, Adversity Response and Problem Inversion are Skills 5, 6 and 7 in the nine-skill framework of scientific-problem-selection, from Anthropic's Bio-Research plugin. Skill 5 plans decision points and what the skill calls the "altitude dance", producing a Decision Tree Map in 2 days. Skill 6 prepares for crises as opportunities and produces an Adversity Playbook in 2 days. Skill 7 navigates around obstacles and produces a Problem Inversion Analysis in 1 day.